Every Monday, a maintainer of a mobile banking SDK wants an agent to bump dependency versions and push a branch. In her old CI scripts she embedded a token in the remote URL, and she is about to tell the agent to do likewise.

On Claude Managed Agents that step is unnecessary. She attaches the repository to the session as a `github_repository` resource that carries an `authorization_token`. Git operations on attached GitHub repositories, namely `git pull`, `git push` and GitHub REST calls, are routed through a git proxy. The proxy injects the resource's `authorization_token` after the request has left the sandbox, the container in which the agent runs its commands.

The agent runs a plain `git push`, and the token is added on the way out without being placed in the sandbox. This routing covers repositories attached to the session.